**Writing an on-call runbook for our Claude Platform MCP tunnel. In what order should an engineer check things when requests fail?**

A request can break at three layers, and they should be diagnosed in this sequence:

1. The outbound connection to the tunnel edge.
2. The inner TLS from Anthropic to your proxy.
3. Routing and IP validation toward the upstream MCP server, the server the proxy forwards to.

For the third layer, include this proxy log line in the runbook: `IP validation failed: <ip> is not a private address`. It means the upstream MCP server resolves outside the RFC1918 private ranges (`10.0.0.0/8`, `172.16.0.0/12`, `192.168.0.0/16`), the only addresses the proxy dials by default. MCP tunnels on Claude Platform are in research preview.